Long refactoring sessions stall whenever Kwame steps away, because Claude Code waits on an approval dialog. He wants the question to reach him elsewhere. Permission relay in a Claude Code channel (an MCP server bridging outside systems and the session) does this. When a dialog opens, Claude Code itself, not Claude, calls the server's handler with four fields:

```ts
const PermissionRequestSchema = z.object({
  method: z.literal('notifications/claude/channel/permission_request'),
  params: z.object({
    request_id: z.string(),
    tool_name: z.string(),
    description: z.string(),
    input_preview: z.string(),
  }),
})

mcp.setNotificationHandler(PermissionRequestSchema, async ({ params }) => {
  send(
    `Claude wants to run ${params.tool_name}: ${params.description}\n` +
    `${params.input_preview}\n\n` +
    `Reply "yes ${params.request_id}" or "no ${params.request_id}"`,
  )
})
```

This TypeScript uses `zod`, and `send()` is his outbound function. He should treat `description` and `input_preview` as untrusted. The server must declare `claude/channel/permission`, and only if it authenticates senders. Channels are in research preview, and Team and Enterprise organizations must explicitly enable them.